While auditing an agent that drafts real estate listings, a developer finds an API key in a sandbox config file. It might be the company's own, or a contractor might have left it there.

Ownership matters when migrating Claude API calls out of `limited` sandboxes in Claude Managed Agents (beta), because calls using another organization's key have to move. For any key other than a Claude Code routine token, which must not be tested, the check works like this:

1. Call the Claude API with the key from outside the sandbox.
2. Read the `anthropic-organization-id` response header.
3. In the Claude Console, open Organization settings and find the **Organization ID** of the session's organization, meaning the one that runs the session.

Differing values mean that another organization owns the key, unless that organization is on the company's list of trusted organizations.